`client.beta().sessions().events().streamStreaming(session.id())` goes in the header of a try-with-resources statement when Java code streams a Claude Managed Agents session over server-sent events (SSE). Inside the block, the user message is sent first and a `for (var event : stream)` loop follows. Iterating the stream object directly requires version 3.3.0 or later of the Anthropic Java SDK.

```java
try (var stream = client.beta().sessions().events().streamStreaming(session.id())) {
    client.beta().sessions().events().send(session.id(), EventSendParams.builder()
        .addEvent(BetaManagedAgentsUserMessageEventParams.builder()
            .addTextContent("Summarize the repo README")
            .build())
        .build());

    for (var event : stream) {
        if (event.isSessionStatusTerminated()) break;
    }
}
```